For months, a coffee roaster's developer has maintained a spreadsheet of IDs and a script that decides whether the tasting-notes agent must be created or modified.

On Claude Managed Agents, one `ant` CLI command (version 2.18.0 or later) replaces both. The agent and its sandbox environment are written as files and synced:

```sh
ant apply agents/tasting-notes.md environments/tasting-notes.yaml
```

On the first run, `ant apply` asks and then creates the resources. After any edit to the files, the identical command is run again to update them.

The spreadsheet's role passes to `claude-lock.json`, which holds the resource IDs. It stays beside the definition files, and in a repository both are committed. The developer should check that no ignore rule drops it, because an `ant apply` run without the lockfile creates duplicates instead of updating the existing agent and environment.